**Is there some lightweight dev harness for MCP Apps, so I'm not setting up a Claude connector just to look at my UI?**

Yes, it's called basic-host, a test host for development included in the `modelcontextprotocol/ext-apps` repository. A host is the application that renders an MCP App's interface. Clone the repository and install the dependencies (macOS/Linux shown):

```bash
git clone https://github.com/modelcontextprotocol/ext-apps.git
cd ext-apps/examples/basic-host
npm install
```

In Windows PowerShell, the second line is `cd ext-apps\examples\basic-host`.

Running `npm start` from that directory starts the test interface, which you open at `http://localhost:8080`. To connect it to the server you are developing, pass that server's URL in the `SERVERS` environment variable when you run `npm start`.